Two bug tickets land on Omar's desk at an online music school. One student gets no microphone or camera test at all. Another reports that only the picture test fails.

The school's page uses the Zoom Probe SDK, Zoom's web diagnostics kit. The Probe SDK runbook in the partner-built Zoom plugin (Anthropic's knowledge-work-plugins repository) has a fast decision tree that maps symptoms to likely causes, and two branches match these tickets.

Getting no media diagnostics points to denied permissions or an insecure context. For the first student, Omar checks whether access was refused and whether the page ran in a secure context.

Failing video diagnostics point to a renderer/target mismatch or an unsupported renderer type. For the second, he confirms whether the target is `video-tag` or a canvas-based renderer, that the renderer matches it, and that the type is supported.